Jonas, a technical writer, has just installed a plugin to store and search his product manuals, and he wonders what must happen before his first request will work.

The plugin is GoodMem, from the Claude plugin marketplace, and the step after installation is configuring GoodMem credentials. There are two ways to do it. The first is to set two environment variables:

```
GOODMEM_BASE_URL
GOODMEM_API_KEY
```

The second is to say "configure GoodMem" in chat and set the values interactively. Jonas seldom edits his shell settings, so the chat route suits him, while a colleague who scripts her setup might prefer the variables. With credentials in place, he can try a prompt such as "Create a memory space called 'project-docs' and ingest this file". If he needs setup guidance along the way, `/goodmem:help` provides it.